To keep a Claude Enterprise MCP tunnel answering requests, you have to move it to a new certificate authority (CA) yourself while the current one is still valid. Waiting for an automatic renewal leads to an outage, because the tunnel stack never renews the CA and an expired CA makes requests fail. One check comes ahead of this CA replacement: if any credential leaked, find out first when you need to respond to the leak.